**Our network team wants the shortest possible allowlist for Claude Desktop on an air-gapped segment. What outbound access does it actually need?**

To run sessions, only your inference provider. That holds for Claude Desktop on third-party (3P) deployed with the offline installer, once two things are configured: `disableAutoUpdates` is `true`, and the model catalog is either off (`modelCatalogEnabled` set to `false`) or mirrored (`modelCatalogUrl` pointing inside your network). In Claude Desktop 19.28495.1 or later, the diagnostic report then doesn't test `downloads.claude.ai` either.

One feature has its own dependency. Web Fetch in Code sessions fails if it can't reach `api.anthropic.com` for its blocklist check, unless you set `skipWebFetchPreflight` to `true`.